A startup founder asks a small job shop for 50,000 units of a part the shop has only ever run in lots of 500. The shop's labor rate has not been set, and the owner wants a number tonight.

The quote-build skill in Claude for Manufacturing tells Claude to flag the extrapolation explicitly when a quantity is far outside anything the plant has run: "A price at 50,000 derived from experience at 500 is not a quote." For a new part with no comparable prior job, Claude is to say so and not produce a confident number off nothing.

For the missing rate, Claude is to name it and the lines it blocks, never invent it, and give no total or unit price by any route. The owner can say "update our labour rate" or set `MFG_LABOR_RATE`.